A legal-research firm is writing the operations runbook for its Claude integration. The draft has a line reading "wait for Anthropic's notice if alert delivery breaks."

That line has to go. The firm uses organization webhooks (beta, Claude API), which send events about an organization to a registered URL. Anthropic gives no notice when it drops an event, when it disables an endpoint, or when it skips an event because the endpoint is disabled.

The runbook needs a catch-up step instead, meaning a check that the endpoint's `state` is `enabled`, followed by a direct look at the resources behind the events. Schedule it at a regular interval, such as once a day. Also run it at three specific times: when event types are first added to an endpoint, after the endpoint has an outage, and after it's turned back on.